**The access check prompt in Claude Tag**

`@Claude what can you access from this channel?` is a recommended first message when starting to use Claude Tag, the way to work with Claude in Slack, in a new channel. It asks Claude to report what it can reach from that particular channel. The question matters because Claude's abilities are not the same everywhere in a workspace: they differ from one channel to the next. Without this grounding, Claude may propose tasks that it cannot actually carry out in the channel where the conversation is happening.